**The structure of a Claude Platform OpenTelemetry trace**

*I've never used OpenTelemetry. I pictured Claude Platform traces as a flat list of log lines. Is that about right?*

Not quite, because a trace has structure. Claude Platform's OpenTelemetry traces are made of spans, and three things describe each one. A span has a name. Spans stand in parent-child relationships, so one span can sit beneath another. Spans also carry attributes. When you read a trace, identify the span by name, see where it sits among its parent and children, and then inspect its attributes. The span reference in the API documentation on platform.claude.com gives the span names, their parents and children, and the attributes for each span, so you can look up the one you care about.